A helpdesk agent fetches driver installers, and failure messages from the browser sometimes contain quotation marks, while saved locations contain backslashes. To keep Claude's view tidy, you wrote code that puts a backslash before each of those characters.

Remove that step when using the browser use tool (`browser_toolset_20260801`). Your application reports downloads as entries in `state_changes`, inside the `browser_state` block of a tool result, and the API converts each entry to a line of text. While doing so, it wraps `url`, `path` and `error` in double quotes and escapes any double quotes and backslashes inside them.

Don't pre-escape these three values. If the browser's reason is `Server rejected "setup.exe"`, the `error` value should be exactly that string, with only the ordinary JSON encoding that your serializer applies. Sanitizing untrusted values is a separate job that remains yours.